**Our fleet is all Macs. What goes in the profile for Claude Desktop when we set up local Cowork for HIPAA? I assume the false values are plist booleans.**

Anthropic's sample writes every value as a string, including `false` and `[]`, although Claude Desktop accepts other encodings too. For Cowork (local mode) under the HIPAA configuration on Claude Enterprise, add these keys to a configuration profile for the `com.anthropic.claudefordesktop` preference domain:

```xml
<key>forceLoginOrgUUID</key>
<string>xxxxxxxx-xxxx-xxxx-xxxx-xxxxxxxxxxxx</string>
<key>isLocalDevMcpEnabled</key>
<string>false</string>
<key>isDesktopExtensionEnabled</key>
<string>false</string>
<key>otlpContentCapture</key>
<string>[]</string>
```

Replace the placeholder with your organization ID. A value that Claude Desktop can't read as one blocks the app on that Mac. Keep the two characters `[]`, because an empty string counts as not set. The sample is a starting point that your organization must confirm against its own needs.